"If it's too soon, surely something will stop me," reasons a developer at a candle manufacturer. She wants to empty two folders in the Amazon S3 bucket that her staff handbook bot used, so that she can disconnect the bucket sooner.

She shouldn't count on an alert. The bucket is customer-owned storage for Enterprise Frontier Safeguards (EFS, in beta) on Claude Platform, and `slab/` and `media/` do need to be empty before its storage destination is deleted. Clearing them early, however, loses data, and Anthropic gives no warning when that happens.

The safe date comes from the last data sent to the bucket. She finds when the retention period for that data ends, adds a few days, and deletes nothing before then. By that point most of the contents have left by themselves, both at the top of the bucket and under `safeguards-data/`.